A managing partner of a wealth management firm is being pressed by her advisors to approve an AI tool and link it to the systems they use daily. She wants a short list of what to settle first. Anthropic offered one in its description of its October 20, 2026 webinar on Claude for Financial Advisors. According to Anthropic, before a firm turns on Cowork and connects it to its CRM (customer relationship management system), custodian and portfolio systems, it needs to know three things exactly:

1. How client data is handled.
2. What the firm's admins control.
3. How the product fits the firm's compliance obligations.

The order in Anthropic's wording matters: these are to be known before Cowork is switched on and connected. The webinar was announced as a session answering the security and compliance questions that such firms asked most.